To add up estimated spend over several prompts in the Python Claude Agent SDK, where each prompt is its own `query()` call with no `resume` or `continue`, keep one number per call. Results within a call carry a running total, so a newer value replaces the older one. A crash may zero the field, and Python types it as optional; a truthiness check rejects both zero and `None`. The addition sits after the except block so that a call ending in an error result still counts. The condition is `isinstance(message, ResultMessage) and message.total_cost_usd`.

```python
call_cost = 0.0
try:
    async for message in query(prompt=prompt):
        if isinstance(message, ResultMessage) and message.total_cost_usd:
            call_cost = message.total_cost_usd
except Exception as error:
    print(f"Call failed: {error}")
total_spend += call_cost
```